An event-planning service has an agent that compares venues, and one long run cost more than expected. The developer has been scrolling through home-made log dumps, trying to see which tool was called most often and where the activity piled up.

The session viewer in the Claude Console, redesigned on August 19, 2026, lays out this information for a session. It has a timeline minimap and a transcript grouped by model request, so the run can be read one request at a time.

Its Inspector panel holds the details: session details and cost, raw events, per-tool statistics, mounted resources, and per-thread activity. For this run, the developer opens the session in the Console, checks the cost in the Inspector, and looks at the per-tool statistics to find the busiest tool. The raw events and per-thread activity then show what happened around those calls.